**Worked example: five rooftop units for Ridgeline**

The proposal-builder skill in Anthropic's Small Business plugin has an output template for the review message that an owner reads before sending a proposal. The template includes a made-up job: five rooftop units for Ridgeline Property Group at USD 18,650. Two parts of that review show how uncertainty is reported.

*Open assumptions.* The template has each assumption paired with what happens if it is wrong, in dollars. The first Ridgeline item reads:

```
- Roof access by existing ladder. If a crane is needed, add USD 1,800.
  This one is stated in the proposal, so it's a change order rather than
  an argument.
```

Because the ladder condition is written into the proposal itself, a crane becomes a change order instead of a dispute with the customer.

*Worth knowing before you send.* This is the risk section. One of its bullets reports that Dana, to whom the proposal would be sent, said "we paid around 8 last time" on the call. That earlier price covered two units, so USD 18,650 for five is consistent. The headline number is still more than double what she remembers, and the review suggests saying so in the cover note. The template calls this bullet the kind of thing that wins jobs, and notes that it came from the call transcript rather than the pricing, and that no template would have surfaced it.

Dana would never read that bullet. Everything above the attachment is for the owner alone, and the risk section is kept out of the customer document. The template tells Claude to keep it honest, since softening it to be encouraging removes the only reason it exists.